Launch Radar (`launch-radar`) is a Claude Managed Agent template in Anthropic's GitHub repository anthropics/claude-for-legal. On a schedule, it scans a product team's launch tracker, which can be Jira, Linear or Asana, for launches that will likely need legal review in the next few weeks. Each launch is triaged against the product counsel's risk calibration. The output is a weekly radar memo that reports what's coming, what needs legal attention and what triggered a flag.